`files.create` is the Google Cloud IAM permission needed for `POST /v1/files` on Claude Models on Google Cloud (Anthropic managed), and its counterpart `files.delete` is needed for `DELETE /v1/files/{file_id}`. These are the permissions that change which files are stored. Of the predefined roles, `roles/claude.user` and `roles/claude.admin` contain both, and `roles/claude.viewer` contains neither.